Different kinds of multi-agent work point to different patterns in Anthropic's January 2026 article "Building multi-agent systems: When and how to use them." For long-running subtasks that are parallel and independent, a coordinator hands work to teammates that last across assignments, a pattern called agent teams. For an event-driven pipeline whose set of agents keeps growing, a router carries what agents publish and subscribe to, known as a message bus. For collaboration in which agents extend one another's findings, they read from and write to a common store directly without a central coordinator, which is the shared state pattern.